**Connect token scope across installs**

Connect tokens work best on a Claude Enterprise MCP tunnel when no two installs share one. An install is the tunnel stack deployed on one cluster or host. If each has its own token, an Owner can revoke one on the tunnel's page while the other installs stay connected. A shared token complicates removal: when an install leaves, you keep the token because another install still uses it, and you replace it on that install after the last removal step.